Each call that a Claude agent makes carries its own time to first token (TTFT), meaning the delay until the model shows any response. One way to lower latency on the Claude API is to trim what each call sends. Another goes the reverse way: accept more input tokens so that the task needs fewer calls and therefore fewer TTFTs. Two techniques make this second trade. Running the known first tool call in your own code is prefetching, and returning more results per lookup is called bigger pages.